Late on a Friday, an operations engineer notices that a colleague submitted a group of Claude requests with the wrong prompt. She is adding two buttons to their internal Python tool, one labelled "stop" and one labelled "remove", and had planned to wire both to a single function.

The Anthropic Python SDK treats these as separate calls on message batches, with different HTTP methods and different return types.

```python
# POST /v1/messages/batches/{message_batch_id}/cancel
batch = client.messages.batches.cancel(message_batch_id)    # MessageBatch

# DELETE /v1/messages/batches/{message_batch_id}
deleted = client.messages.batches.delete(message_batch_id)  # DeletedMessageBatch
```

Her "stop" button maps to `cancel`, which posts to the batch's `/cancel` path and returns a `MessageBatch`. Her "remove" button maps to `delete`, which sends a DELETE to the batch's own path and returns a `DeletedMessageBatch`. Each call is made on `client`, the SDK's client object, and takes the batch's ID.